Registering an encryption key and attaching it can be done by hand on Claude Platform on AWS, with no script involved. The place to do so is the Claude Console. The programmatic path exists next to it: the Admin API's external key routes, found at `/v1/organizations/external_keys` and authorized by AWS IAM actions such as `RegisterKey`, `ListKeys`, `GetKey`, `UpdateKey` and `DisableKey`.